Chat and session tags in Claude Enterprise attach a cost code to work done outside a project. They work on:

- Chats outside projects on web and desktop, including Research.
- Cowork, in the cloud or on your computer.
- Claude Code in the terminal, on the web, in VS Code (2.1.345 or later), in routines, and in the desktop Code tab.

For the desktop Code tab, sessions on your computer need Claude Desktop 19.9903.0 or later.